**Can I tweak settings to force more thinking when recording test conversations, or does that spoil a preserved-thinking test?**

You can, for a capture made specifically to test your harness. The Claude API's preserved-thinking check needs `thinking` blocks in the assistant turns to have anything to verify. Get them by driving the conversations with tasks that need reasoning, or by raising `output_config.effort`. On Claude Fable 5.2, use `"max"`:

```json
{
  "output_config": { "effort": "max" }
}
```

Keep everything else as production sends it. The check compares the `system` prompt, the `tools` and the earlier messages, and the test is meant to reveal how your production harness handles them between requests.